**There's an ML-DSA-65 key for the Access Transparency log now. Must I demand its signature? And what about rotation day?**

Not before February 12, 2027. Until that date, leave the ML-DSA-65 key out of your required set.

For the transparency log (in beta, read through the Compliance API), the keys required to sign a checkpoint, the log's signed commitment to its entries, come from Anthropic's Published key fingerprints table: those listed as signing on the date of the fetch. What the API's verifier key set contains does not change that list. Also leave out any key whose algorithm you do not support.

On the switch date of a planned rotation, require either the old ECDSA key or the new one, whichever the checkpoint names.